Anthropic's Enterprise Search plugin, kept in the anthropics/knowledge-work-plugins GitHub repository, is aimed at a problem that its README lays out under the heading "Philosophy." According to the README, knowledge workers lose hours every week looking for information that is spread across many tools. The answer does exist somewhere: it may sit in a Slack thread, an email chain, a doc or a wiki page. Getting to it, the README says, means searching each tool one at a time, cross-referencing the results, and hoping that the right place was among those checked.